A platform engineer at a media company has been asked to pilot agents that take on complex jobs by themselves. She is unsure how to describe a job to one, how people should work alongside it, and how to keep an eye on what it is doing. She would rather watch it done than read a checklist. The webinar "Mastering Async Agents: Production Insights from Cognition Labs", available on demand from Cognition and Anthropic, includes real demos on those three points for async agents: task definition, collaboration patterns and monitoring. Async agents are agents that work independently on complex tasks. Alongside this practical implementation guidance, the session presents usage patterns and best practices, including lessons learned from production deployments.